**Q: A teammate's worker lives in another Google Cloud project. If my `claude-haiku-5-5` turn pauses, can I hand her the token so her worker finishes it? We're both on Claude Models on Google Cloud (Google managed).**

No, her project can't use it. A resumption token from Resumable Messages (beta) is what lets a later request continue a paused turn, and its use is restricted. Ordinarily only the organization and workspace that received the token may send it. On the Google-managed platform, the Google Cloud project stands in for both of those, so the resuming request must come from the project that got the token.

Run the resume from your own project, and do it within 24 hours of the response that returned the token, since it expires then.